A board-game rules helper is being ported between languages, and a check for "spend cap reached" that compares plain text never succeeds. The Claude API puts an error code, which names one specific cause, in `error.details.error_code` on some errors, and each SDK exposes it in its own form.

- **Java:** `errorCode()` and `type()` each return an `Optional`, so the value has to be unwrapped.
- **Ruby:** `error_code` and `type` are symbols, not strings.
- **Go:** every code has a constant, compared against a `*anthropic.Error` named `apierr`: `apierr.ErrorCode() == anthropic.ErrorCodeEnforcedSpendLimitReached`.
- **Rust:** `error.error_code() == Some(&ErrorCode::EnforcedSpendLimitReached)`, used as a guard on `CallError::Api(error)`, with `ErrorCode` from `anthropic::error`.

The Messages API adds this code to its spend-cap 429, but Claude Managed Agents doesn't. The set of codes can grow, so a missing or unfamiliar code should be handled by its `type` or HTTP status.